# Three habits to unlearn when receiving Claude Managed Agents webhooks

Habits from ordinary web development cause trouble for endpoints that receive webhooks from Claude Managed Agents, which is in beta on the Claude API and Claude Platform on AWS.

**Habit 1: letting the framework answer with a redirect.** A rule that adds a trailing slash or forwards to a canonical hostname is harmless for browsers. Anthropic never follows redirects, though, and the first `3xx` disables the endpoint with `auto-disabled: endpoint URL returned a redirect (3xx)`. The registered URL must answer directly. Any `2xx`, such as 200 or 204, acknowledges the delivery. All other responses count against the endpoint, and failures other than a `3xx` are retried.

**Habit 2: forwarding an old address to a new one.** A moved receiver needs a new registration. Add an endpoint with the new URL, subscribe it to the same event types, and delete the old endpoint afterward. Update `ANTHROPIC_WEBHOOK_SIGNING_KEY` as well, since the new endpoint signs with its own secret.

**Habit 3: treating the latest arrival as the latest state.** This Python fragment, where `last_state` is a local dictionary, trusts arrival order:

```python
last_state[event.data.id] = event.data.type
```

Order is not guaranteed. A `.deleted` event can land before the `.archived` event of the same resource, which would leave the dictionary saying that a deleted resource is merely archived. Likewise, `session.status_idled` can land before a `session.outcome_evaluation_ended` that was produced earlier. Fetch the resource and use what it says:

```python
if event.data.type == "session.status_idled":
    session = client.beta.sessions.retrieve(event.data.id)
    notify_user(session)
return "", 204
```

Here `event` is the verified event, `client` is `anthropic.Anthropic()`, and `notify_user` is your own function.